**Q: What does it actually look like when an AI makes stuff up? Examples, please.**

Made-up content from an AI model is called a hallucination, and it shows up in many ways. Three examples are citing a research paper that doesn't exist, producing fake statistics, and getting facts wrong about real people or real events.

Anthropic has shown a case of the first kind with its assistant Claude. Asked about papers written by Jared Kaplan, Claude confidently gave answers, and none of the titles actually existed. Anthropic noted that finding an example like that took a while, because it has put a lot of work into reducing hallucinations in Claude.